Planning an assistant for his company's leadership team, a startup engineer wonders what a central agent should be wired to besides the person typing requests. The Chief of Staff Agent, an example among the Claude Agent SDK recipes in Anthropic's claude-cookbooks repository, offers one layout he can study.

Its architecture diagram, in `claude_agent_sdk/chief_of_staff_agent/flow_diagram.md`, has the user talking to the Chief of Staff Agent, which in turn connects to six components:

- a `CLAUDE.md` file, serving as the agent's memory
- a `financial_data/` directory
- tools
- slash commands
- output styles
- hooks

The user's only arrow in the diagram points at the Chief of Staff Agent, and each of the six components hangs directly off that agent. The engineer can go through the list item by item and compare it with his own design.